A startup building a code review bot on Microsoft Foundry already has legacy zero data retention (Legacy ZDR) enabled for its Azure subscription. The founder wants to switch the bot to a different Claude model and expects the existing arrangement to apply whichever model she picks. The model she has in mind belongs to the group that Anthropic designates Covered Models.

Covered Models have their own rule: they require 30-day data retention unless the customer qualifies to use them with zero data retention. Legacy ZDR on the subscription doesn't settle whether her company qualifies.

Before changing the bot's model, she should ask her Anthropic account team whether the company qualifies to use Covered Models with zero data retention. If it doesn't, using such a model through Microsoft Foundry means accepting 30-day retention.